A bug report reaches the maintainer of a lab-inventory assistant. A researcher who pays for a Claude subscription and also belongs to her institute's API account says she was never asked which one should cover the app's usage.

Nothing is broken. On the approval page for Linked billing, a beta Claude Platform OAuth feature that bills an app's usage to the customer's organization, the **Select an organization** screen is skipped when the person belongs to just one Claude Platform organization. An organization with only a Claude subscription isn't counted, so she has one. A colleague in several Claude Platform organizations may see the screen even if only one is able to link, and in that case it also lists the organizations that can't link. The maintainer can close the report with this explanation.